A startup founder who still closes most deals himself finds that each customer's story is scattered. An objection came up on a call, a pricing question arrived by email, and the deal record sits in the CRM, the customer relationship management system. He wants an AI assistant to consider all of it together. Sybill, a plugin in the Claude marketplace, claims to handle this. Its listing states: "Sybill unifies the fragmented signals across calls, emails, and CRM into a single coherent picture that Claude can reason over." In the listing's account, the work is divided. Sybill brings the three kinds of signal together, and Claude reasons over the combined picture. The founder would connect Sybill to Claude using the "Add to Claude" link on the listing, then ask his question about a deal once instead of checking calls, emails and CRM separately.